**Surely byte-identical `system`, `tools` and `messages` text can't fail Claude's preserved-thinking check? Mine still does.**

It can, because some changes are easy to miss in a diff. A `prefix_binding_mismatch` entry in `input_transformations` (returned by the Claude API under the `thinking-binding-controls-2026-08-01` beta header) says that what precedes a thinking block differs from what the block recorded. When your comparison of those three fields finds nothing, check these suspects:

- **A URL for an image or document:** the address is the same, but the content behind it has changed.
- **An MCP server:** its list of tools has changed.
- **The thinking blocks themselves:** one was left out, moved to another position, or put back into the history.